A penetration tester advising a client looks at thousands of scan results and knows the real danger is often several weaknesses that an attacker could link together. He wants to know which of those linked paths would actually work in this client's systems. Tenable Hexa AI addresses this by using Claude Mythos to apply adversarial reasoning, that is, reasoning as an attacker would, against the customer's vulnerability scan data. According to its Claude Marketplace listing, the result is a set of vulnerability chains that are viable in that customer's environment. Each chain comes with evidence and with a fix to break it, so the tester would have both the support for a finding and the change that cuts the path. The listing files this under "Apply frontier AI reasoning."